It took 2.5 weeks for 49% of Smartsheet's employees to become active users of the AI platform that the company had opened to its whole workforce. The launch date coincided with Smartsheet's fiscal year kickoff, and 272 people finished their training on that first day. These adoption figures, given in the Smartsheet case study, describe the company-wide rollout of Claude Enterprise.